Four severity levels, CRITICAL, HIGH, MEDIUM and LOW, are used to rate findings from the Claude Security plugin for Claude Code. They are assigned from exploitability and impact, along the lines of the CVSS v4.0 qualitative scale. Beside its severity, each finding lists its confidence, impact, preconditions, exploit scenario and a recommendation focused on the outcome. A person reads all of this in `CLAUDE-SECURITY-RESULTS.md`, which sits in the `CLAUDE-SECURITY-<timestamp>/` directory that each scan creates in the repository.